**Q: Honestly, AI makes me uneasy as an artist in ways I can't quite name. Does the Claude Academy creative course deal with that, or does it skip the uncomfortable stuff?**

It addresses that unease directly. "AI Fluency for Creative Work" on Claude Academy is designed to help creators navigate five concerns about AI:

- Authenticity anxiety
- Dependence
- Settling for good enough
- Slop fatigue and guilt by association
- "What I do is worthless"

The video in the first lesson names these five patterns, and being able to name them is one of that lesson's goals. An exercise in the same lesson asks you to choose the concern that resonates most and to describe the specific experience or fear behind it.